**Q: I'm moving my personal Claude account into my company's Team organization next week. My custom skills come along automatically, right?**

They don't. Custom skills don't move when you migrate a personal Claude account to a Team or Enterprise organization, so download any you want to keep before you migrate. For each skill you created or uploaded:

1. Navigate to Customize > Skills.
2. Find the skill in your list and click it to view the details.
3. Click the "..." button next to the toggle.
4. Select "Download."

That saves a copy of the skill. Do it ahead of next week's migration, while the skills are still in your personal account.